Next to a table of designed binders, a protein-engineering or pharma team expects more than interface confidence from a structure predictor, which is the standard first filter and nothing further. That is the view taken by binder-gauntlet, a skill in Anthropic's anthropics/life-sciences repository, and it answers with three deliverables: (A) controlled evidence that binding holds up under checks the design loop did not optimise against, (B) a developability profile per design, and (C) an honest dossier that says what went unchecked. It works with any target and whatever tools are installed, while citing common open tools and thresholds from the literature.